**The P&L narrative example in Anthropic's Small Business plugin**

Anthropic's Small Business plugin lives in the GitHub repository anthropics/knowledge-work-plugins. Its month-end-prep skill contains a worked example, `reference/examples/pl-narrative.md`, that shows how a monthly profit-and-loss (P&L) summary written for a business owner should read. The subject is a sample company, Cascade Candle Co., a small direct-to-consumer candle maker that sells mainly through Shopify and occasionally at local markets. The month is March 2024.

The example begins with raw material. Three key figures are set against February: revenue of USD 18,400 (USD 15,200 the month before, +21% month over month), cost of goods sold (COGS) of USD 7,360 (against USD 5,776), which leaves a gross margin of 60% where February had 62%, and net income of USD 4,150 (against USD 3,100, +34%). A short list of drivers accompanies them: a spring collection launched on March 8, beeswax costs up about 8% from a new supplier, and Shopify fees that rose with volume while other expenses stayed flat.

These inputs become a plain-language narrative that speaks to the owner as "you". It moves through five parts in sequence. A bold headline gives net income and its change from the prior month. Revenue follows, with what drove it. Gross margin comes third, with the reason it moved. Other expenses get a brief paragraph, and a numbered watch list for the next month closes the piece.

Putting the headline first is deliberate. The example's notes say a good narrative opens with the headline number rather than a preamble, and the sample's first line reads: "March came in at USD 4,150 net — your best month yet, up 34% from February."